# Policy review: application control rules for Claude Desktop SSH sessions on Windows

A colleague drafted these rules so that Claude Desktop can use an OpenSSH client for SSH remote sessions on Windows devices:

```
Rule 1: allow ssh.exe (the copy that the version check found)
Rule 2: allow claude-ssh-askpass.exe by its current folder
Rule 3: allow claude-ssh-broker.exe by publisher, current file version only
```

**Rule 1 is incomplete.** The `ssh-keygen.exe` that sits beside that `ssh.exe` needs permission as well. Confirm also that the rule targets the right program. Without `sshClientPath`, Claude Desktop needs Microsoft OpenSSH (Win32-OpenSSH) at 9.4 or newer. When `sshClientPath` names a program, check that program instead. It may be a non-Microsoft client when `sshTransport` is `system-openssh`. In each case, security software must let the client run.

**Rule 2 will break at the next update.** The file is one of Claude Desktop's sign-in helpers, and the helpers' folder changes with every update. Match on the publisher, `Anthropic, PBC`.

**Rule 3 is too narrow.** A publisher rule for the helpers should accept any product name and any file version.

**One helper is missing.** There are three, and the draft omits `claude-ssh-proxy.exe`.

The corrected rules:

```
Allow: ssh.exe found by the version check, and ssh-keygen.exe beside it
Allow: claude-ssh-askpass.exe, claude-ssh-broker.exe, claude-ssh-proxy.exe
       publisher = Anthropic, PBC; any product name; any file version
```

Blocking the helpers has a visible cost. When Windows refuses to start them, `ssh` has no way to display its prompts, and it refuses any host whose key isn't already on record.